**Q: Can Claude tell me who's booked, who's off and who reports to whom, using our Productive data?**

Yes, the Productive connector for Claude covers those questions through two areas on its Claude marketplace listing. Under resourcing, it can view team bookings, time off and service allocations. Under people and organization, it can look up people, teams, roles and reporting structure. The listing's verbs for these two areas are "view" and "look up", whereas it uses verbs such as "create" and "update" for projects and tasks. What Claude can see is governed by the same permissions you have in the Productive app, according to the listing.